One spreadsheet says the model swap on a Claude-based code-review bot saved money, and another says it barely moved. The first counted cached input at its discounted price, while the second priced all input as fresh.

The cost-margin gate, one of three adoption gates in an eval-driven cost-reduction search, removes this ambiguity. A candidate passes only if it is strictly cheaper than the incumbent configuration by more than a margin registered before round 1, measured at the stated pricing basis. The pricing basis names the price sheet, whether costs are cache-adjusted, and whether promo or standard rates apply. One run's reported cost can diverge severalfold across bases.

The team locks one basis, records a margin, and reruns the comparison. A saving that falls inside the margin fails the gate, and a pass still needs the quality-band and mechanism gates.